A release manager sees hardening patches arrive together with tests and asks whether the tests have passed. In Stage 1 (Default Attack Surface Reduction) of the attack-surface-analysis skill, part of the Claude Security plugin for Claude Code, they have not been run, and running them is the user's job.

The stage tells Claude to run nothing. It delivers the regression suite as `regression.patch` in the stage's directory, a single patch that adds its files under a new folder, `attack-surface-regression/`. A README in it explains how to run the suite on the ungated install and then with the gates applied, gates being the patches that put unused code out of an attacker's reach. Every gate is reported as unverified until the user has run the suite, so the release manager should follow that README before treating any gate as tested.